**When an interruption is unacceptable**

Some long Claude Code jobs have to run to the end without pausing. Running one over SSH from Claude Desktop carries a risk: with a Claude account, the sign-in that Desktop provides on the remote machine expires, an expired sign-in leaves the task waiting or stopped, and Desktop never shows the time remaining on it. For work like that, skip the SSH session and start a cloud session.